`AsyncAnthropic` behind a `.with_raw_response` accessor means that body reads on the result are awaited in the `anthropic` Python SDK 1.x, and any other `Async*` platform client means the same. A second valid sign is an `await` on the `.with_raw_response...(...)` call itself, as below. The enclosing function alone does not settle the question. When adding `await`, check that the read is not awaited already, because a double await is a mistake.

```python
raw = await client.messages.with_raw_response.create(...)
message = await raw.parse()
```